Greptile, an AI code review company with a team of 10 engineers, considered building its own agent harness, the infrastructure that orchestrates an agent's steps and tools. It chose the Claude Agent SDK as its orchestration layer instead. In Anthropic's case study, co-founder and CEO Daksh Gupta explained the reasoning: "It became clear to us that the value was to spend all of our time building better tools for code review."